**What a client receives on WebSocket connect**

On opening a WebSocket connection to the email agent demo in anthropics/claude-agent-sdk-demos, a client is sent the templates of the UI State and Components System. Two separate server messages carry them. An array typed `ComponentTemplate[]` arrives in a message whose type is `component_templates`, and an array typed `UIStateTemplate[]` arrives in one whose type is `ui_state_templates`. The field name is `templates` in both cases.

```typescript
{ type: 'component_templates', templates: ComponentTemplate[] }
{ type: 'ui_state_templates', templates: UIStateTemplate[] }
```